Stripping last turn's reminder out of `messages` before adding a new one looks like tidy housekeeping, but in a Claude Fable 5.1 conversation it invalidates the thinking blocks that followed the removed text. Rewording an old reminder has the same effect, since both are edits to earlier turns. The correct habit is to add a new copy every turn and touch nothing older. This applies to turn-scoped system messages, such as the tool-call batching nudge: `role: "system"` entries with `clear_at: "next_user_message"`, in beta on the Claude API under `mid-conversation-system-clear-at-2026-08-21`.